**What stays the same between the warming call and the real call (Python)**

Two `client.messages.create` calls share a cached prefix when they use one model and one system prompt with an explicit `cache_control` breakpoint. In the Anthropic Python SDK code here, only `max_tokens` and the user message differ: 0 and a placeholder at startup, 1024 and the real question afterward. Thinking configuration and `output_config.effort` must also match, or the entry written early may never be hit. This arrangement is Claude API cache pre-warming.

```python
client = anthropic.Anthropic()
SYSTEM_PROMPT = [{"type": "text", "text": "...", "cache_control": {"type": "ephemeral"}}]

# At startup
client.messages.create(
    model="claude-opus-5-6",
    max_tokens=0,
    system=SYSTEM_PROMPT,
    messages=[{"role": "user", "content": "warmup"}],
)

# When a user asks something
response = client.messages.create(
    model="claude-opus-5-6",
    max_tokens=1024,
    system=SYSTEM_PROMPT,
    messages=[{"role": "user", "content": "How do I implement a binary search tree?"}],
)
```